**Our staff like their plugins in claude.ai and Cowork, but I don't want those plugins following developers into Claude Code. Is turning everything off my only choice?**

There is a narrower control. In Claude Code managed settings, set `syncClaudeAiPlugins` to `false`:

```json
{
  "syncClaudeAiPlugins": false
}
```

This stops the sync into the Claude Code command line and into the **Code** tab of Claude Desktop, and it leaves plugins on in claude.ai and Cowork.

The alternative on a Claude Team or Enterprise plan, the switch for plugins and skills under **Policy** in **Organization settings**, is much broader. With it off, members can't add or use plugins in claude.ai, and Cowork tasks on their computers start without plugins.